Typos keep interrupting a developer who generates sample dialogue for a voice-controlled kitchen timer. He works in zsh, calls the Claude API with Anthropic's `ant` CLI, and has started defining aliases so that he types fewer command names from memory.

Shell completion, where the shell fills in commands as he types, is a better fit than aliases. The CLI ships completion scripts for bash, zsh, fish and PowerShell, and the `ant @completion` command generates the one for a given shell. In zsh he writes the script to a file named `_ant` in the first directory of `fpath`:

```bash
ant @completion zsh > "${fpath[1]}/_ant"
```

The script then needs to be loaded. He can restart the shell, or stay in the current session and run:

```bash
autoload -U compinit && compinit
```